**At what level does the schema go in a Claude Messages API request: top level, inside `messages`, or somewhere else?**

It is nested two levels under a top-level key. For JSON outputs, `output_config` sits beside `model`, `max_tokens` and `messages`. It holds `format`, and `format` holds `type: "json_schema"` and your `schema`:

```json
{
  "model": "claude-opus-5-6",
  "max_tokens": 1024,
  "messages": [
    {"role": "user", "content": "Extract the book and author: I just finished Emma by Jane Austen."}
  ],
  "output_config": {
    "format": {
      "type": "json_schema",
      "schema": {
        "type": "object",
        "properties": {
          "title": {"type": "string"},
          "author": {"type": "string"}
        },
        "required": ["title", "author"],
        "additionalProperties": false
      }
    }
  }
}
```

This schema mirrors the shape of Anthropic's documented example: an `object` with `properties`, a `required` array that names every property, and `"additionalProperties": false`.